**coi-serviceworker isn't doing anything for my Zoom app. I keep the script in an assets subfolder, but its location shouldn't matter, should it?**

Location does matter. `coi-serviceworker.js` is the service worker that enables SharedArrayBuffer for the Zoom Meeting SDK Web on hosts that don't allow custom headers, and the Zoom plugin's guide (anthropics/knowledge-work-plugins repository) names two causes when it fails: the service worker is not registered, or it is not at the root.

The guide's fixes follow from that. Ensure `coi-serviceworker.js` is in the root directory, so move it out of the subfolder. Check that the service worker is registered under DevTools > Application > Service Workers. Finally, try a hard refresh with Ctrl+Shift+R.